**Operator service account or customer access token: the first check**

The operator service account of your OAuth app and a customer's access token are the two credentials that the Claude API accepts for billing a customer in Claude Platform OAuth linked billing (beta). On `403 user_profile_not_billable`, check this before anything else. Any other credential is refused, including an API key that isn't bound to a service account and a service account that operates no OAuth app, such as an operator that you replaced. The fix is to correct the request.